A marketing coordinator pasted the wrong draft into a Slack thread where Claude was helping, and removed the message a few minutes later, after Claude had read it. He assumes the text is now gone everywhere and wonders what is actually kept.

For Claude Tag, the Claude app that works in Slack channels, Anthropic stores two things about the conversations Claude works in. One is a transcript of each conversation, which includes everything Claude read while working. The other is the set of memory notes Claude keeps for each channel.

His assumption is wrong on the first item. Deleting a message in Slack doesn't remove it from a transcript that already includes it, so the draft that Claude read remains in the stored transcript even though the thread no longer shows it.